A valuation started without a financial model "will result in incomplete work," according to Anthropic's initiating-coverage skill, found in the equity-research plugin of its financial-services repository. For that reason the skill blocks its valuation step until the Task 2 model exists and supplies revenue and EBITDA projections, terminal-year metrics and 5 years of projected free cash flow (unlevered, for the discounted cash flow calculation). If the model is missing, Claude is told to halt at once, explain that financial modeling comes first, and produce no placeholder figures. This gate guards Task 3, Valuation Analysis.